Finding an article that matches a query, suggesting an item related to one a user liked, and spotting a record that looks unlike the rest all depend on measuring similarity of meaning. Those tasks are search, recommendations, and anomaly detection. Each becomes possible to compute once text is represented numerically, and that numerical representation is a text embedding. Developers working with Claude obtain such embeddings from a provider outside Anthropic, for example Voyage AI by MongoDB.